The incident.io connector for Claude lists four tools whose names begin with `alert_`: `alert_list`, `alert_show`, `alert_source_list` and `alert_stats`. It also lists two tools whose names begin with `incident_`, which are `incident_create` and `incident_list`. All six appear under the Tools heading of the connector's page in the Claude marketplace on claude.com.